A translation service runs Claude on Amazon Bedrock for publishers. One publisher has left, and a developer proposes handing its leftover setup to a new client to save a few steps.

Enterprise Frontier Safeguards (EFS), which keeps retained prompts and responses in customer-controlled storage, rules this out. A Bedrock project or a user profile (the record identifying an end customer to Anthropic) must never be reused for another end customer. Each EFS customer is isolated in a project of their own, which lets Anthropic separate an issue with one customer from the rest.

The new client gets a fresh project through the AWS CLI, version 2.42.0 or later:

```bash
aws bedrock create-project \
  --name example-co \
  --data-retention mode=aws_review \
  --region us-east-1
```

The developer keeps two values from the response, the project's ID and its ARN, since later onboarding steps use both.